Players of a live trivia game complain that the AI host feels slow, and the developer wants a speedier serving option. The studio has accounts on several clouds and has not committed to a model.

Fast mode is the Claude Platform option to evaluate, and availability narrows the choices quickly. It exists on the Claude API, Google Cloud Vertex AI and Microsoft Foundry. Neither Claude Platform on AWS nor Amazon Bedrock supports it, so both AWS routes drop off the list.

The model also matters. Claude Opus 5.6 has no fast mode unless the Fast Mode docs page lists it. On Vertex AI only Claude Fable 5.2 and Claude Mythos 5.2 have fast mode, plus Opus 5.6 if that page lists it for Vertex. A Vertex-hosted trivia host would therefore use Fable 5.2 or Mythos 5.2, and checking that page comes before any plan built on Opus 5.6.